A tunnel can be cut off when someone applies upgrade steps meant for a different starting version. For that reason, moving a Claude Enterprise MCP tunnel begins with finding out what it currently runs. Open claude.ai, go to **Organization settings > Tunnels** (https://claude.ai/admin-settings/tunnels), and read the tunnel's page, which indicates the path to take. This move is called MCP tunnel migration, and it applies when the tunnel is off the list of supported releases or when a later release is needed.